Delivery pauses but traffic continues: that's the outcome on Claude Platform and Claude Platform on AWS when the only broken storage is the bucket for readable prompt and response copies and for Safety Cases. Nothing from either category arrives there until Anthropic can write to it again. In the Enterprise Frontier Safeguards beta, this one rule covers both Transcripts and Safety Correspondence, the category made up of Safety Cases, Safety Notices, and your Safety Case Responses.